# How to fetch a Plugin version with curl

These steps call the Claude API's Get Plugin Version endpoint, part of the Plugins API. It works only for Claude Enterprise organizations. Claude Platform (Claude Console) organizations and organizations with HIPAA readiness enabled do not have it.

**1. Pick a credential.** Use an Admin API key that carries the `read:plugins` or `read:org_audit` scope. A Compliance Access Key with `read:compliance_org_data` also works, but that scope is accepted only while the Compliance API is enabled.

**2. Set the identifiers.** Put the Plugin's ID, which starts with `plugin_`, in `PLUGIN_ID`. Put a Plugin Version ID starting with `pluginver_` in `VERSION`, or use the word `latest` to get the newest version.

```bash
PLUGIN_ID=plugin_01JyHfbRkZvD1gW7oTqXc3Ne
VERSION=latest
```

**3. Send the request.**

```bash
curl https://api.anthropic.com/v1/organizations/plugins/$PLUGIN_ID/versions/$VERSION \
    -H 'anthropic-version: 2026-10-21' \
    -H "Authorization: Bearer $ANTHROPIC_API_KEY"
```

**4. Keep the version header.** The command omits the beta header `anthropic-beta: ce-plugins-2026-09-01`, which the endpoint accepts but does not require. Any request that leaves the beta header out must send `anthropic-version`, so that line has to stay in this command.

**5. Read the result.** A 200 response holds a `PluginVersion` object for the version named by ID, or for the Plugin's newest version when the path ends in `latest`.